**S3 event notifications for Enterprise Frontier Safeguards storage**

S3 event notifications are one of the settings to configure on the bucket that stores an end customer's data under Enterprise Frontier Safeguards (EFS) on Amazon Bedrock. They should cover both `review-cases/` and `review-notices/`. Their job is to make sure that no Safety Case goes unnoticed. Whoever holds the S3 bucket and KMS key, whether the platform serving Claude or its end customer, sets up these notifications, and that same party is the one who reviews Safety Cases.